Hookify rule files, the markdown files that define each rule of Anthropic's hookify plugin, live in the `.claude/` directory. Their names follow the pattern `hookify.<name>.local.md`. The hookify README's quick start gives an example:

```bash
/hookify Warn me when I use rm -rf commands
```

The plugin analyzes this request and creates the file `.claude/hookify.warn-rm.local.md`, where `warn-rm` fills the `<name>` part of the pattern.